**Questions and answers about Peec AI for Claude**

*Where is Peec AI found?*
It has a plugin listing in the Claude marketplace on claude.com, where a link labeled "Add to Claude" offers to add it. The tagline describes it as a way to analyze a brand's visibility across LLMs, meaning large language models.

*What does the listing say that it monitors?*
The description opens with this sentence: "Monitor and analyze your brand's visibility across AI search engines."

*Which measures does it track?*
Three are named. In the listing's words, "Track your visibility, sentiment, and share of voice and compare to competitors."

*Does it cover only the user's own brand?*
According to the listing, no. Tracking is paired with comparison to competitors.

*Which of its tools are report tools?*
Peec AI has three, one each named for a brand, a domain and a URL. They are `get_brand_report`, `get_domain_report` and `get_url_report`.

*What are the remaining tools?*
The other five are listing tools, named for projects, brands, prompts, topics and tags. Their identifiers are `list_projects`, `list_brands`, `list_prompts`, `list_topics` and `list_tags`.

*How can someone tell the two kinds apart?*
The first word of the identifier settles it. A Peec AI tool that starts with `list_` belongs to the group of five, and one that starts with `get_` belongs to the group of three.